Which `anthropic-beta` value does a beta feature of the Claude API need when it is called from a terminal? With the Anthropic CLI, `ant`, the developer does not have to answer that, because the header is filled in without manual work. The automatic handling is tied to how the command is named: it comes with commands that start with the `beta:` prefix.